**Q: I heard Claude Managed Agents left beta on the Claude API and is only beta on the cloud providers. True?**

No, the status is the same everywhere. Claude Managed Agents is beta on each of its four supported platforms:

- Claude API
- Amazon Bedrock
- Claude Platform on AWS
- Claude Models on Google Cloud (Anthropic managed)

Its beta header is `managed-agents-2026-04-01`. The status shows in SDK code too: in Python, you create an agent through `client.beta.agents.create`. Note that Amazon Bedrock and Claude Platform on AWS are listed as two separate platforms, and both carry beta status.